**When is giving Claude tools a bad idea? Everything I read only covers the upside.**

On the Claude API, three situations argue against tool use.

First, Claude can answer from training alone. Summarizing a document, translating a paragraph or answering a general-knowledge question needs no tool round trip.

Second, the exchange is one-shot Q&A with no side effects. When nothing has to be run, a tool has no job to do.

Third, the response is trivial enough that tool-calling latency would dominate it. Each tool call costs at least one extra round trip, and on a lightweight task that overhead can exceed the work itself.

If your feature falls into any of these, send a plain request and use Claude's text reply.